Generic design instructions are a pitfall when steering Claude Opus 4.8 away from its default cream-and-serif look. Phrases such as "don't use cream" or "make it clean and minimal" tend to move the model to a different fixed palette. The output changes, but variety does not appear. An explicit spec is a reliable alternative because Claude Opus 4.8 follows such specs precisely. Name the colors, the typography and the layout that you want in the prompt.